Zero Data Retention (ZDR) for Claude Code on Claude for Enterprise does more than stop Anthropic from storing prompts and responses after a response is returned. Once ZDR is enabled for a Claude Code organization, certain features that require storing prompts or completions are disabled automatically at the backend level. The set of disabled features is not fixed: features released in the future may be disabled too if they need to store prompts or completions.